**`AADSTS50011` redirect mismatch**

`AADSTS50011` is a sign-in error that can appear while setting up the remote Microsoft 365 connector for Claude Desktop on 3P. It points to the redirect URI on the app registration that the organization created in its Microsoft Entra tenant. There are two causes. The URI may differ from the required value, which must be exactly:

```text
http://127.0.0.1/callback
```

Alternatively, the URI may have been registered under *Web* when it belongs under *Mobile and desktop applications*. Re-check the redirect URI's value and platform, and correct whichever is wrong.